**Q: I found a file called analyzer.md while browsing Anthropic's plugin repo. What is it for?**

That file, at `plugins/skill-creator/skills/skill-creator/agents/analyzer.md` in the `anthropics/claude-plugins-official` GitHub repository, defines the Post-hoc Analyzer agent. The agent belongs to the skill-creator plugin, which creates new skills, improves existing skills and measures skill performance.

The Post-hoc Analyzer works on the results of a blind comparison, in which a comparator picks a winner, "A" or "B", between the outputs of two skills. Its stated purpose is to "Analyze blind comparison results to understand WHY the winner won and generate improvement suggestions." It therefore has two jobs: explaining the win and proposing changes.